**When do I find out that my agent's model can't handle async tools? I figured the deployment would save fine and then fail at 3 AM when the schedule fires.**

You hear about it in the request itself. For scheduled deployments in Claude Managed Agents (beta), the Deployments API checks the agent's models at two moments: when you turn async tools on by setting `async_tools` to `{"type": "enabled"}`, and when you change the agent while async tools are already on. If a model doesn't support them, that request gets a 400 error.

So handle the 400 in whatever code creates or updates the deployment. You can then use an agent whose models support async tools, or set `async_tools` to `{"type": "disabled"}`.